**Q: WorktreeCreate as an HTTP endpoint instead of a shell script. No stdout there. Where does the path go?**

It goes in the response body. A Claude Code HTTP hook (`type: "http"`) receives the event's JSON as the POST request body, and for WorktreeCreate it answers with a `hookSpecificOutput` object that names the event and carries the directory in `worktreePath`:

```json
{ "hookSpecificOutput": { "hookEventName": "WorktreeCreate", "worktreePath": "/absolute/path" } }
```

Claude Code uses that directory as the working directory for the isolated session. If your endpoint fails or returns no path, worktree creation fails with an error. Keep `.` and `..` segments out of an absolute path, since Claude Code refuses those.